Updates to the app signal panel reach a Zoom Meeting SDK app on Windows through one callback in the IMeetingServiceEvent interface. Being wrapped in `#if defined(WIN32)` does not excuse a Windows listener class from providing it, according to the partner-built Zoom plugin's guide in Anthropic's knowledge-work-plugins repository. That required method is `onAppSignalPanelUpdated(IMeetingAppSignalHandler* pHandler)`.